**Working tunnel calls that still carry a deprecation notice**

Requests that succeed today may be relying on a migration window. In MCP tunnels on Claude Platform (research preview), the current combination is the path `/v1/tunnels`, the beta header `mcp-tunnels-2026-06-22` and a Workload Identity Federation token scoped to `workspace:manage_tunnels`. A client that sends `mcp-tunnels-2026-05-19` with the scope `org:manage_tunnels` has all three items to update, because it is using the deprecated Admin API surface at `/v1/organizations/tunnels`.